# Design note: tool-using agents on Claude Opus 5.6

An agent built on the Messages API has to respect several tool-related rules when it moves to Claude Opus 5.6 (`claude-opus-5-6`). Breaking any of them can return a 400 error.

**Choosing tools.** The `tool_choice` setting is spelled `toolChoice` in the Java and PHP SDKs and `ToolChoice` in C# and Go. Claude Opus 5.6 takes two types for it: `auto`, the default, and `none`. A design that forced a tool call on an earlier model needs to move that demand into the prompt by asking for the call there.

**Computer use.** The request declares the `computer_toolset_20260801` toolset, and earlier tool versions are not valid for this model. Teams arriving from Claude Opus 5, 4.8, 4.7, 4.6, 4.5, 4.1 or Claude Sonnet 5 should plan for more than a renamed declaration, since the toolset changes their agent loop as well.

**The advisor tool (beta).** The model named as advisor must be a supported one. Sonnet models, Haiku models and Opus models older than Claude Opus 5 are rejected by the API. All supported advisors return their advice encrypted, so code coming from Claude Opus 4.8, 4.7, 4.6 or Claude Sonnet 5 that reads the advice text needs an update.

**Conversation history.** The agent should treat past turns as fixed whenever it passes thinking blocks back to Claude Opus 5.6. Rewriting an earlier turn in such a request can cause it to fail.